**Q: Glean search request body, as the enterprise-search skill uses it: what can go in it?**

`POST /rest/api/v1/search` retrieves ranked results from the Glean index for a query and optional filters. The enterprise-search skill's API reference in anthropics/claude-tag-plugins lists seven request fields:

- `query` holds the search terms and is required for meaningful results.
- `pageSize` sets how many results to return, though servers may return fewer.
- `cursor` is the pagination token from a previous response.
- `requestOptions` carries filters and hints.
- `timeoutMillis` is a server-side timeout, and exceeding it yields a `408`.
- `maxSnippetSize` is a hint for snippet length in characters.
- `disableSpellcheck` is a boolean that tells the server not to auto-correct the query.